**Worked example: migrating two self-hosted Claude Managed Agents environments from GKE 1.35**

A team runs self-hosted Claude Managed Agents on Google Kubernetes Engine (GKE) 1.35 with two installs of the sandbox chart. One uses namespace and Helm release `cma`. The other uses `cma-batch`, with the values file `cma-batch-values.yaml`. Both must move from the Agent Sandbox add-on's `v1alpha1` API to `v1beta1`, and a newer release is also waiting.

Since 1.35 precedes 1.36.3-gke.1767000, the release upgrade goes first. The team starts the move only after deciding that the new release is staying, and then upgrades the cluster so that GKE serves both APIs.

The values files come next. The first sets `gke.sandboxAPIVersion`, so that entry is removed. In both files, the team compares any `image.tag` or `image.references` against the server's release.

From the top directory of the server's release archive, each environment gets its own switch:

```bash
kubectl -n cma delete sandboxwarmpools --all
helm upgrade cma kubernetes/chart --namespace cma -f cma-values.yaml --wait
kubectl -n cma rollout restart deployment

kubectl -n cma-batch delete sandboxwarmpools --all
helm upgrade cma-batch kubernetes/chart --namespace cma-batch -f cma-batch-values.yaml --wait
kubectl -n cma-batch rollout restart deployment
```

The restarts reach each dispatcher and any egress gateway. An install that used `--set` options would pass them here too.

After the two cluster-wide steps (storing every object as `v1beta1`, then recording it as the only stored version), the owner references are updated once per namespace:

```bash
for ns in cma cma-batch; do
  for object in $(kubectl -n "$ns" get pvc,secrets,pods,services -o jsonpath='{range .items[?(@.metadata.ownerReferences[0].apiVersion=="agents.x-k8s.io/v1alpha1")]}{.kind}/{.metadata.name} {end}'); do
    kubectl -n "$ns" patch "$object" --type=json -p '[{"op":"replace","path":"/metadata/ownerReferences/0/apiVersion","value":"agents.x-k8s.io/v1beta1"}]'
  done
done
```

With that edit, a deleted sandbox leaves no volumes or Secrets behind. The team finishes by checking the migration.